As a budgeted agent session runs in the Claude Managed Agents beta, the platform keeps a tally of its spending. Everything consumed by the session enters that tally, priced at public list rates. The tally is known as the session's list cost, and it is the number that the budget limits. The ceiling that it is checked against is `max_list_cost` in the `budget` object (`maxListCost` in Java and PHP, `MaxListCost` in C# and Go).